**Q: `numRows` in my Snowflake SQL API response is bigger than the number of rows in `data`. Where did the rest go, and how long do I have to get them?**

They are likely in other partitions, the pieces a result is split into. The snowflake-api skill's reference in Anthropic's claude-tag-plugins repository explains that `partitionInfo[]` holds one entry per partition and that only partition 0 comes inline with the `200` response. You request the others by index:

```
GET /api/v2/statements/{handle}?partition=N
```

Responses for partitions after the first are gzip-compressed (`Content-Encoding: gzip`) and contain nothing but `data`, with no metadata, so keep the column descriptions from the first response. Partitions are immutable, and each can be fetched independently for 24 hours.